A stray zero-width space or soft hyphen can be the reason that Claude refuses a message from an MCP App, even though nobody sees it in the text. Invisible characters are acceptable only where Claude recognizes them as belonging to an emoji or to a writing system, such as Thai, Hindi or Persian. Any others should be left out of the message that the app passes to `app.sendMessage`, the method that sends text from an MCP App to Claude.